**Is a code execution result always either output or an error?**

*I've modelled the code execution tool's result block in the beta Messages API as a two-way union, success or failure. Am I missing a case?*

You are missing one. The `content` of a `code_execution_tool_result` block has three variants in the beta Messages API: a `code_execution_result`, an `encrypted_code_execution_result` (which holds standard output in encrypted form), and a `code_execution_tool_result_error`. The error variant's `error_code` is `invalid_tool_input`, `unavailable`, `too_many_requests` or `execution_time_exceeded`.

On the outer block, `content` and `tool_use_id` are required and `cache_control` is optional. An error case looks like this:

```json
{
  "type": "code_execution_tool_result",
  "tool_use_id": "srvtoolu_abc123",
  "content": {
    "type": "code_execution_tool_result_error",
    "error_code": "execution_time_exceeded"
  }
}
```